**Egress gateway on clusters where Amazon VPC CNI enforces network policy**

A Kubernetes cluster whose network policy is enforced by Amazon VPC CNI needs one extra address when you enable the self-hosted Claude Managed Agents egress gateway, the `cma-egress` proxy that sandboxes use to reach the internet. Besides the API endpoint's own addresses, list the cluster IP of the `kubernetes` Service, written with a `/32` suffix. You can read it from the `CLUSTER-IP` column of `kubectl get service kubernetes -n default`. The entry belongs in `egress.gateway.apiServerCIDRs` in `cma-values.yaml`. On such a cluster, `egress.gateway.apiServerPort` stays at `443`.